**Q: Surely the return on AI agents is capped by how good the technology is. Isn't that what Accenture says too?**

Accenture argued the opposite in Anthropic's 2026 State of AI Agents report. Its statement read: "The ROI ceiling isn't set by the technology—it's set by the willingness to redistribute authority, redesign workflows, and trust intelligent systems with consequential decisions." ROI here means return on investment. On this view, the limit comes from three organizational choices rather than from the technology. Accenture also predicted a divide within the year, saying that "2026 will separate enterprises that deployed AI agents from those that transformed around them."